During a tabletop exercise at an e-bike manufacturer, someone asks, "If an admin switched off the page where we track Claude's security controls, would our monitoring tell us?" The engineer who maintains the alerts is about to say yes, since events from that page already reach the company's security information and event management (SIEM) system.

The accurate answer is that it cannot be counted on. Those events come from the Activity Feed of the Compliance API, whose `org_security_control_attestation_updated` activities record changes to attestations, the values an organization saves for its security controls. The feed does not record each time the Security posture page is turned off or on, so a detection rule should not be relied on to catch it. The engineer should list this case as not covered by the feed, and should not take a silent rule as evidence that the page stayed on.